**Q: I want to attach our `/oss-review` memo to an engineering ticket that people outside the privilege circle can read. I assume the header at the top has to come off first?**

A: Correct. The `/oss-review` skill in Anthropic's claude-for-legal ip-legal plugin says to strip the work-product header before any external delivery, and it specifically includes attaching the memo to an engineering ticket outside the privilege circle. That header is prepended from the `## Outputs` part of the practice profile and differs by user role. Consider whether to attach the memo at all, though. The skill notes that the memo and any dependency list reviewed may be privileged, confidential or both, that the output inherits that status, and that it should be distributed only within the privilege circle.